**Tracing four turns through a hand-managed message thread**

Following the variables turn by turn shows how Python code drives a message thread, the beta Claude Messages API feature (`message-threads-2026-08-12`) that holds a conversation server-side so later requests stay small. Code that skips the SDK's thread helper tracks four things: `history` (its own full copy of the conversation), `previous_id` (the last response id), `replayed` (whether the last reply came from resending the whole conversation in a new thread) and `threaded` (whether a thread is still usable). They start as `[]`, `None`, `False` and `True`.

**Turn 1.** With no `previous_id`, the code sends everything with `thread={"type": "create"}`. Only after the call succeeds does it record the turn:

```python
history.extend(new_messages)
history.append({"role": "assistant", "content": reply.content})
previous_id = reply.id
```

**Turn 2.** An id exists, so the code continues. It repeats the create request's `model`, `max_tokens` and `cache_control`, and omits `system` and `tools`:

```python
reply = client.beta.messages.create(
    model="claude-opus-5-6", max_tokens=16000, cache_control={"type": "ephemeral"},
    messages=new_messages,
    thread={"type": "continue", "previous_message_id": previous_id},
    betas=["message-threads-2026-08-12"],
)
```

On success `replayed` is set to `False`, `history` holds two exchanges, and `previous_id` moves to the new reply.

**Turn 3.** Suppose this reply has `stop_reason == "refusal"`. That thread should not be continued. The code sets `previous_id = None` and returns before touching `history`, which still holds two exchanges.

**Turn 4.** Because `previous_id` is `None`, the request is a create carrying `system` and `history + new_messages`. The refused messages are left out or reworded. If `history` ends in a `tool_use` block that is still waiting, the new messages must include a `tool_result` for it.